**Subagents and already-invoked skills**

A subagent in Claude Code, an agent that receives a delegated task, doesn't see the skills already invoked in the main conversation. It begins with a fresh, clean context. The exception is a fork, which starts with a copy of the conversation. Starting fresh doesn't cut a subagent off from skills entirely: it can still find and invoke them through the Skill tool, provided it has that tool.